**Update Bundle (Claude Tag)**

Update Bundle, part of the Claude Tag beta organization API, changes a Bundle's name, description or instructions. A Bundle is what an organization attaches to a Slack channel or workspace to give Claude Plugins, repositories, credentials and domains.

```
POST /v1/organizations/claude_tag/bundles/{bundle_id}
```

The update is partial, so any field the request leaves out stays unchanged. Sending null or an empty string for `description` or `instructions` clears that field.